**Rock-bottom price on the Claude Batch API?**

Claude Haiku 5.5 with prompts up to 100,000 tokens: $0.05 per million input tokens and $0.25 per million output tokens, the lowest batch rate listed. Watch the condition, because Haiku 5.5 is priced by prompt length. A request whose prompt is over 100,000 tokens pays $0.25 input / $1.25 output instead, five times as much. Prompt length counts all input tokens, including cache reads and cache writes, and each request is priced on its own. Claude Haiku 4.5 is listed at a single batch rate of $0.50 / $2.50, which is higher than either Haiku 5.5 tier. The Batch API processes requests asynchronously.